The nature of the work points to the architecture for an application built with the Claude API. A well-defined process, along with the reliable and predictable operation that most production applications need, calls for a series of Claude calls set in advance, which is a workflow. Varied, unpredictable user requests that take creative problem-solving, where the exact requirements can't be fixed beforehand, call for giving Claude basic tools and letting it plan, which is an agent.